**Functional tests for Claude skills**

Functional tests are the part of skill testing that verifies a skill produces correct outputs, according to Anthropic's Complete Guide to Building Skills for Claude. They check four things: valid outputs are generated, API calls succeed, error handling works and edge cases are covered. The guide's sample test uses a Given/When/Then format:

```
Test: Create project with 5 tasks
Given: Project name "Q4 Planning", 5 task descriptions
When: Skill executes workflow
Then:
  - Project created in ProjectHub
  - 5 tasks created with correct properties
  - All tasks linked to project
  - No API errors
```